**To save future edits, could I open the Claude Enterprise tunnel proxy to a really broad IP range for our one server that isn't on a private address?**

Use the narrowest range that covers the server instead. The MCP tunnel proxy has allowed address ranges, which default to the RFC 1918 private ranges, and a routed server outside them needs its range added to `upstream.allowed_ips`.

Watch for one side effect: the list replaces the default. Once you set it, the private ranges are no longer included automatically, so also list the ranges that your other servers use. All routes share this setting. Edit it under `gateway.config` in your chart values, or in `config/mcp-proxy.yaml` on Docker Compose, and reuse any existing `upstream` key.